**Q: How far back does `/pre-meeting` look in my email with a client?**

That depends on the kind of review you are preparing. The `/pre-meeting` skill, which builds a client review prep document in Anthropic's Claude for Financial Advisors plugin for Claude Cowork, has Claude search your connected email (Gmail or Outlook, for example) for correspondence with the household's email address. The window follows the review timeframe you chose. A quarterly review covers roughly the last 3-4 months of messages, and an annual review covers about 12 months. For an ad hoc review the skill sets no fixed span and asks for whatever window is appropriate for that meeting.